A travel booking company's checker saw an attestation missing on Monday, failed all its retries on Tuesday, and saw it missing again on Wednesday. The developer cannot decide whether Tuesday reset the count.

It did not. In the daily Security posture check of the Claude Compliance API, a row 10 placeholder stands in for a missing Activity Feed activity behind an attestation that the endpoint shows. It resolves once two runs in a row do not show the attestation. A run that did not read the organization neither counts toward those two runs nor restarts them. An organization is not read when its call returns a 404 or its calls fail after retries. A run that shows `not_evaluated` is ignored in the same way.

Monday is therefore the first run and Wednesday the second, so the placeholder resolves on Wednesday. Tuesday alone could not have resolved it.